**Why `terraform destroy` refuses on a Claude apps gateway trial in AWS**

A destroy of the Claude apps gateway AWS Terraform deployment from anthropics/claude-code still refuses if only the config has been edited, since the provider reads the value from Terraform state. An intermediate `terraform apply` fixes this: it records the change on the RDS instance and the ALB, and it switches RDS to `skip_final_snapshot`. After that, `terraform destroy` can remove the trial. The config change that starts this sequence is `deletion_protection = false`.